Writing an allow rule for `rm -rf ~` or `rm -rf /` won't make such a command run when Claude Code is in `dontAsk` permission mode, and a `PreToolUse` hook can't approve it either. Recognized critical-path removals with `rm` or `rmdir` are beyond both. Three other actions share that status in this mode: subscribing to MCP events, reading from a network path, and making the first file transfer from your computer to a supporting connector, unless that connector is Google Drive, Gmail, or Microsoft 365.